Mei maintains a dozen custom actions for her agency's copy of the Claude Agent SDK email agent demo. They send replies and post notes into the chat. A colleague wants to add dashboards, and Mei asks whether the tools her code relies on would change.

Under the demo's UI State and Components Specification, an undated proposal with an unchecked checklist, they stay. `ActionContext`, the TypeScript interface of operations available to actions, keeps these existing members:

- `emailAPI`
- `callAgent`, which takes `AgentOptions` and returns `Promise<StructuredOutput>`
- `notify` and `log`
- `sendEmail`
- `addUserMessage` and `addAssistantMessage`

The only new member is `uiState`, whose `get` and `set` methods read and write the persistent data that components display. The proposal describes UI state as opt-in, used only when code accesses it explicitly, so Mei's actions would continue to work without adopting it.